# How to Audit Telemetry Coverage and Monitor Health with the Bronto Connector

The Bronto connector lets Claude examine how well an organization's telemetry in the Bronto observability platform is being watched and used. These steps draw on the capabilities in Bronto's Claude marketplace listing.

1. **Connect the right endpoint.** Bronto has endpoints by data region, EU or US. Connect the one for your region.

2. **Sign in with your existing Bronto login.** Authentication works through OAuth, SSO or Google Social. Admins control which login methods are permitted for MCP (Model Context Protocol) access, so use a method your admin allows.

3. **Ask about monitoring gaps.** Ask Claude which datasets are ingesting data but have no monitoring.

4. **Ask about unused data.** Ask which datasets are heavily ingested but never searched.

5. **Ask about staleness.** Ask which datasets have gone stale.

6. **Ask where errors are concentrated.** Claude can pull org-wide error summaries, and the listing's capability line for this audit work ends with "at no search cost."

7. **Request the per-dataset picture.** Claude can audit monitoring, search and ingestion coverage for each dataset.

8. **Check the monitors you already have.** A monitor can exist and still have silently stopped working. The connector lets Claude health-check existing monitors to spot those cases.

Steps 3 and 8 address different gaps. The first finds datasets with no monitor at all, and the second finds monitors that are in place but no longer functioning.